"A slower prep doc is the fallback, a half-built one never is" is how the `/pre-meeting` skill of Anthropic's Claude for Financial Advisors plugin justifies not ending a turn with a read outstanding. If a subagent dispatch errors, hits the concurrent-subagent limit, reports `CANNOT CALL` or is still out at turn's end, redispatching it fixes nothing, so Claude repeats the read itself with system, tools, schema and window unchanged. The research-platform read follows separate rules, and an `IDENTITY MISMATCH` return counts as a question to the advisor. The skill heads this instruction "Finish every read in this turn."